**Attaching the ID to every Bedrock request has one model-level catch**

Code that adds a user profile ID to all Claude requests on Amazon Bedrock needs a condition on the model. For one model, a request carrying the ID can fail with a `400`; the fix is to leave the ID off and accept that such requests won't be attributed to an end customer. All remaining models take the ID. The model to special-case is Claude Opus 4.1.